**I asked for plain paragraphs, so why might Claude still send headers and bullets?**

*Claude drafts email replies for us. The instructions are laid out with Markdown headings, nested bullets and bold keywords because that's easier for our team to read. Surely only the words count, not the layout?*

The layout can count too. With current Claude models, including Claude 4.6 and later models and Claude Haiku 4.5, the formatting of your prompt might influence the formatting of the response. A useful habit is to write the prompt in the style you want back.

For email replies, rewrite the instructions as ordinary paragraphs and drop the headings, bullets and bold text. Taking Markdown out of the prompt can reduce the Markdown in Claude's output. It is an influence and not a guarantee, so keep an explicit statement of the format as well.